**Code review not repeated — earlier findings still open** is a **Claude Code Review** check run title in Claude Code's Code Review feature. It tells you two things: Code Review kept the result of an earlier review after your latest push, and Important findings from that earlier review remain open. You can respond by pushing a fix, or you can comment `@claude review` on the pull request to get a review anyway.